**Q: Stack is up and the API key is set for the riv2025 long-horizon coding agent demo. How do I get my container image onto the ECS service?**

Two steps remain in the infrastructure README of the archived anthropics/riv2025-long-horizon-coding-agent-demo repository. First, from the project root, build the image, tag it with the EcrRepositoryUri stack output, log in to ECR and push:

```bash
docker build -t claude-code-agent:latest .
ECR_URI=<EcrRepositoryUri>
docker tag claude-code-agent:latest $ECR_URI:latest
aws ecr get-login-password --region us-east-1 | \
  docker login --username AWS --password-stdin $ECR_URI
docker push $ECR_URI:latest
```

Second, force a new deployment so that the ECS service uses the new image, filling in the EcsClusterName and EcsServiceName outputs:

```bash
aws ecs update-service \
  --cluster <EcsClusterName> \
  --service <EcsServiceName> \
  --force-new-deployment
```